**How can I find out which of our groups have their own Claude Code managed settings, and which group takes priority?**

One call in the Claude API's beta Organization endpoints answers both questions:

```
GET /v1/organizations/claude_code/managed_settings/rbac_groups
```

It lists the organization's RBAC Groups (role-based access control groups) that have Claude Code managed settings. The list is ordered by precedence, highest first, so the first entry is the group with the highest precedence. To read one group's settings on their own, send a `GET` to `/v1/organizations/claude_code/managed_settings/rbac_groups/{rbac_group_id}`.